Input and partial output both appear on the bill when a Claude API response is cut off after it has begun to stream. The user may end up seeing only a notice, since the app discards the fragment, but the charge still includes the input and whatever output was produced up to the stopping point. This is how a refusal partway through a stream, triggered by a safety classifier, is billed.